`${VAR}` entries in the managed MCP allowlist and denylist are placeholders for environment variables. Claude Code 2.1.219, released July 24, 2026, changed where their values came from. They began resolving from the startup environment and from managed-settings env. Settings-file env, the earlier place they resolved from, was no longer used for these entries.